**Planning context space when Claude reasons before answering**

A developer who estimates how much of a Claude model's context window a conversation will occupy has to count more than prompts and answers. The reasoning that Claude does ahead of its reply takes up part of that window too. This reasoning is the Claude API's thinking feature, and a response reports the output tokens spent on it in `usage.output_tokens_details.thinking_tokens`:

```json
{
  "usage": {
    "input_tokens": 64,
    "output_tokens": 505,
    "output_tokens_details": {
      "thinking_tokens": 163
    }
  }
}
```

Here 163 of the 505 output tokens went to thinking.